The step catalogue of Binder Gauntlet, the de novo miniprotein binder guide in Anthropic's anthropics/life-sciences repository, says that steps are independent on a machine with several GPUs or on a cluster. Several can therefore be started in the background, either different batches of candidates or different structure predictors over the same batch. The limit is the number of GPUs on hand or the number the quota allows. The catalogue warns that on a cluster, going beyond that limit only queues jobs as `Pending` while their deadlines tick.